"Claude Science" is the on-screen name of two different things: the old Claude Science desktop app, which has closed, and the current Claude Science inside Claude. Because the label is identical, it cannot tell a user which one they have. Two checks settle it: how they got Claude Science and where they open it. Each version has documentation of its own.